**Worked example: setting up goals and funnels in Savri from a chat**

Suppose a site owner who uses Savri, a web analytics platform, wants to review and tidy the conversion goals and funnels for one site through the Savri Claude Connector. The requests below are matched to the tools whose names fit them.

1. *"Which goals does this site have?"* The fitting tool is `savri_list_goals`.
2. *"Add a new goal and remove the old one."* Two tools cover this, `savri_create_goal` for the addition and `savri_delete_goal` for the removal.
3. *"Show me the existing funnels, then build another."* Funnels are listed with `savri_list_funnels` and added with `savri_create_funnel`.
4. *"What are the numbers for that funnel?"* The connector's tool for funnel statistics is `savri_get_funnel_stats`.
5. *"Delete the funnel I no longer need."* The last of the four funnel tools, `savri_delete_funnel`, applies here.

Had the owner asked about properties instead, a parallel set of three tools would apply: `savri_list_properties`, `savri_create_property` and `savri_delete_property`.

Two access conditions, both stated in Savri's listing, frame the whole session. Claude reaches only sites to which this owner already has access in Savri, so a site outside that access stays out of reach. In addition, read and write scopes (the permissions given to the connector) are granted separately at consent time. The session above mixes lookups with creations and deletions, so the owner has both grants to consider when giving consent.